**Claude Agent SDK: how do I pick the model, limit how long the agent goes on, and point it at a folder?**

Three session options handle those jobs. The `model` option picks the model, and `cwd` sets the working directory; both names are identical in TypeScript and Python. The cap on the number of turns is spelled differently by language: `maxTurns` in TypeScript and `max_turns` in Python. In TypeScript, the three look like this:

```typescript
const options = {
  model: "claude-sonnet-5",
  maxTurns: 8,
  cwd: "/path/to/repo",
};
```

Pass that object to `query()` as `options`. The Python equivalent is `ClaudeAgentOptions(model="claude-sonnet-5", max_turns=8, cwd="/path/to/repo")`. All three fields are optional, so you can leave out any that you don't need.